**Environment variable credentials in vaults**

Environment variable credentials in vaults are a Claude Managed Agents (beta) feature tied to the cloud environment, the default option in which Anthropic runs a fresh Linux container for each session. They are among the features you give up by choosing a self-hosted sandbox, where a worker program on your own infrastructure carries out the agent's bash and file tool calls.